The retry helper in a brewery-inventory assistant defaults to three attempts. Renewing a taproom's Claude credentials failed with a `500`, the second attempt failed too, and the helper is about to try a third.

It shouldn't. In Linked billing, a feature of Claude Platform OAuth (a Beta Service), a refresh at `auth.claude.com` that might have worked gets one immediate retry. If that retry returns new tokens, the assistant stores them and uses only them. If it returns anything else, gets no answer, or can't go out in time for the 30-second window, the refresh token must not be sent again.

A read timeout, meaning no answer came in time, gets no retry at all, because the refresh might still be running. After a read timeout or a lost answer that can't be recovered, the assistant stops refreshing that taproom and links it again.